**Catching host typos in sandbox site lists and `domain:` rules**

A host name spelled wrong in a Claude Code sandbox site list or a `domain:` rule can be detected automatically as of version 2.1.361 (January 6, 2027). Which command to use depends on what you want. For a list of the mistyped hosts, run `claude doctor`. To be offered a fix for them, use `/doctor`.